Two tools, `search_docs` and `view_skill`, appear together under the "Tools" heading of a Claude marketplace listing for a plugin that gives agents Postgres documentation and skills. No other tools are listed there. The plugin that provides this pair is pg-aiguide, whose listing says it helps AI coding tools generate better PostgreSQL code.